An estate agent named Devi gets most of her enquiries through chat. She wants ads that lead people into a WhatsApp conversation, and forms that collect details from interested buyers. Before installing anything in Claude, she checks whether those ad types are supported.

The marketplace page for the plugin Meta Ads by OG: Facebook & Instagram Ads answers this under "What's included". It names a component, `meta-ads`, described as "Meta Ads (Facebook and Instagram) with Opus Growth". The description lists campaigns, ad sets, ads, Instagram post ads, click-to-WhatsApp, Messenger and Instagram Direct ads, lead forms, audiences, pixels and conversions. Both of Devi's needs appear there: click-to-WhatsApp ads for the chats and lead forms for buyer details. Messenger and Instagram Direct ads are on the same list if she wants other chat channels.